# Troubleshooting: "Cannot open agents" after pressing `←` in Claude Code

**Symptom.** You press `←` to move an interactive Claude Code session to the background while entries are queued. The session stays in the foreground, and a notice beginning `Cannot open agents` appears.

**Cause.** Queued messages, meaning text submitted with `Enter` while Claude was working, normally travel with the session, and Claude reads them in the background in the order you sent them. Some entries can't make that move: commands, `!` shell commands, and certain messages, such as one with an IDE selection attached. One of these in the queue blocks the switch.

**Fix.** Get the blocking entry out of the queue, then press `←` again.

- *A command or `!` shell command.* Wait for it to run at the end of the turn, or take it back by pressing `Up` from the first line of the input box and then clear the box.
- *A `!` shell command with other entries queued.* Waiting is the only option. Claude Code takes shell commands back only when the input box is empty and nothing else is queued, and it switches the box to shell mode when it does so. Otherwise they stay listed with their `!` prefix and run after the turn ends.
- *A message that can't move.* Wait until Claude has read it.

**Related problem: text vanished during the switch.** Taking text back while `←` is still waiting to background the session cancels the switch and leaves the text in the input box. Taking it back at the very moment the session moves makes it disappear with the foreground screen, unsent. Each such message has its own command history entry. Reopen the session and press `Up` on an empty prompt with nothing queued to recover it.